A ready-made request body saves your code from collecting the agent's `id`, the `environment_id` and the optional values one at a time before it calls the SDK's session-creation method for Managed Agents. The Anthropic Terraform provider's GitHub repository, `anthropics/terraform-provider-anthropic`, demonstrates this in its `managed-agents/coding-agent` example, where the command below prints the entire body from the output named `session_request`.

```bash
terraform output -raw session_request
```